**Dated next steps and documentation after a client meeting**

Next steps that carry dates, together with clear action items, are how every client review meeting should close. The meeting also needs a record: notes on the meeting and any change to the client's Investment Policy Statement (IPS) are to be documented. On compliance, all materials are to be kept in line with firm policies and regulatory requirements. These rules come from the notes to the `client-review` skill, which Anthropic publishes in the meeting-prep-agent plugin of the anthropics/financial-services GitHub repository.